Pools, timeouts and connection patterns are part of how a MongoDB client is configured, whichever supported driver language the client is written with. For optimizing this client connection configuration, the Claude marketplace plugin MongoDB (Self-Managed MCP) provides a dedicated skill among its seven, and that skill is called `mongodb-connection`.